**Q: What gets through from an unlisted org's server-managed settings when someone runs `claude -p` or the Agent SDK on a machine with `allowedAdminConsoleOrgUUIDs`?**

Just the restrictions. In `claude -p`, the Agent SDK, and the VS Code extension, Claude Code 2.1.337 and later take only the restrictive parts of the server-managed settings of an organization that's missing from `allowedAdminConsoleOrgUUIDs`. That organization's hooks, environment variables, helpers, plugins, and allow rules are dropped. MCP servers defined in those settings never load, and that rule covers every kind of session, interactive terminal sessions included. This comes up while the developer isn't signed in to your organization but is logged in to another one. Versions before 2.1.337 apply those settings without these limits.